An engineer at a weather-station maker is listing what her team must build so that a support agent can read firmware versions from an internal registry. The company uses Claude Models on Google Cloud (Anthropic managed), and she had penciled in "prebuilt worker plus environment key".

Both items change on that platform. For Claude Managed Agents (beta) self-hosted sandboxes there, you write your own worker, and it authenticates with Google Cloud credentials instead of the environment key.

The registry lookup is a custom tool, a tool that your code executes. After the agent emits `agent.custom_tool_use`, her worker runs the lookup and sends the output as a `user.custom_tool_result` event. It should also act on each custom tool call's permission outcome, which the SDK worker does in certain versions and any hand-written worker should replicate.